**Keeping Claude Desktop users on Code only**

An organization with Code on, `coworkTabEnabled` set to `false` and `chatTabEnabled` not `true` cannot rely on defaults to keep people on Code alone. It should set `desktopHome` to `off` explicitly, since that value holds, and set it on the configuration server too if one sends the settings. Claude Desktop v5.1231.0 (2026-11-10) read the unset key as `off` in that setup at launches after 12:00 PM PT on November 10, 2026, then as `standard` from 12:00 PM PT on December 17, 2026. On versions 4.4212.0 through 4.23118.1, the unset key already read as `standard` there after the November 10 cutoff.